Before any code exists for a grant-finding assistant, its team must choose between the Messages API and Managed Agents. The design mock-up shows a line under the search box that says what was just found and what comes next, with no reasoning on screen.

That line matches progress updates: short notes that Claude writes between tool calls. Only the Messages API can display them, through a beta setting on select models such as Claude Opus 5.6. In the Python SDK's `client.beta.messages.create`, two arguments turn it on:

```python
thinking={"type": "adaptive", "display": "updates"},
betas=["thinking-display-updates-2026-08-18"],
```

Managed Agents has no counterpart. An agent has no `thinking` field, so there is no display setting to change. If the team picks Managed Agents for other reasons, the app follows the agent's progress with session events instead.